**`"tool_use"` as the stop reason in a mixed advisor turn**

`stop_reason: "tool_use"` on the Claude Messages API can coexist with an unanswered call to the beta advisor tool (`advisor_20260301`). It appears when the executor model, in a single turn, both left an advisor call pending and called one of your client tools. In that case `"pause_turn"` is not used. Run your tool, send back the `tool_result` blocks, and the pending advisor call executes at the start of that next request.